**I can't tell what to expect from large language models. Sometimes they impress me and sometimes they fall flat. Is there a course that explains what they can and can't do?**

Claude Academy's "AI capabilities and limitations" addresses exactly that question. Its goal is to give you an accurate mental model of what large language models can and cannot do. The course works through five topics: next-token prediction, knowledge, working memory, steerability and context limits. It has 13 lessons and 1 quiz, and it takes 3.5 hours to complete.